A manager who sees "3 open" on a quality dashboard will assume those three are all the open nonconformance reports (NCRs), even when the dashboard only holds the ones processed by a particular tool. To prevent that misreading, the Claude for Manufacturing plugin puts a fixed sentence at the top of the page every time: "Tracks NCRs run through this plugin since [date of the oldest record]. Not your full quality library." This sentence is the opening banner of the plugin's Quality Register.